Each time a veterinary clinic chain gives Claude another internal tool, such as appointment slots or vaccine stock, an engineer reissues the server certificate to add one more hostname. The fifth reissue raises the question of whether a single name could do the job.

It can. The chain uses an MCP tunnel in Claude Enterprise and issues the tunnel's server certificate itself. In that case the certificate's Subject Alternative Name, the extension that lists the names a certificate is valid for, may take either of two forms: a DNS name for each route's hostname, or one wildcard that covers all routes.

```text
*.<your-tunnel-domain>
```

The engineer substitutes the tunnel's own domain and issues the certificate with that entry. Listing every route's hostname remains acceptable. The rule is relevant only to teams that issue the server certificate themselves.